**How does `new Client()` in the Anthropic PHP SDK authenticate when I give it no key?**

It finds credentials in the environment. A client built with no arguments can use any of three sources: the `ANTHROPIC_API_KEY` variable, the `ANTHROPIC_AUTH_TOKEN` variable, or a profile created by running `ant auth login` with Anthropic's `ant` CLI.

```php
use Anthropic\Client;

$client = new Client();
```

For local development, including work on Claude Managed Agents through `$client->beta`, this default form is the preferred one. Set one of the two variables or log in with the CLI, and leave the key out of your PHP files instead of hardcoding it.